# Building a Python helper that finds a Slack channel's own Claude Tag values

An administrator wants to list the settings that a channel sets for itself, apart from those it inherits. The Claude Tag API supports this. It is a beta (header `experimental-claude-tag-2026-10-21`) for Claude Enterprise organizations only, and this task needs an Enterprise Admin API key with just the `read:claude_tag` scope.

Start with the read. The method takes the channel's `slch_` ID, and the applied values arrive on `channel.settings`:

```python
import anthropic

client = anthropic.Anthropic()  # key in ANTHROPIC_API_KEY

channel = client.beta.organization.claude_tag.slack_channels.retrieve(
    "slch_011CZkZmRt4vNq8sHbYw2KdX",
    include_inherited=True,
)
print(channel.settings.instructions)
```

Ownership is recorded in the response's `sources` object. Type `slack_channel`, paired with `slack_channel_id`, means the channel set the value. Type `slack_workspace`, paired with `slack_workspace_id`, means the workspace passed it down. The helper works on that JSON as a dictionary:

```python
def set_by_channel(sources):
    names = []
    for name, src in sources.items():
        entries = src if isinstance(src, list) else [src]
        if any(e["type"] == "slack_channel" for e in entries):
            names.append(name)
    return names

sample = {
    "enabled": {"type": "slack_workspace",
                "slack_workspace_id": "slws_011CZkZnWa7xPc3uJfZe5LgT"},
    "instructions": [{"type": "slack_default"}],
    "model": {"type": "slack_channel",
              "slack_channel_id": "slch_011CZkZmRt4vNq8sHbYw2KdX"},
}
print(set_by_channel(sample))  # ['model']
```

The list check exists for `instructions`. Text from every level is joined, so its source is an array, while `enabled` and `model` each have one object, as do `environment_id`, `guest_policy` and `reply_mode` in the documented example response. The sample excludes `enabled` because its value comes from the workspace, as happens when a workspace turns Claude off.